`deniedResolvedAddresses` is the Anthropic Sandbox Runtime (srt) setting that extends the resolved-address check, which tests allowed hostnames against denied addresses before a direct dial. The check already covers loopback, link-local, the host's own addresses and IPs in `deniedDomains`, but other private IP ranges are covered only if the user lists them in `deniedResolvedAddresses`. If they are left out, a wildcard entry on a domain whose DNS the user does not control can be aimed at services on the user's LAN.